**Telling one Skill from another in the Claude API**

A value like `skill_01JAbcdefghijklmnopqrstuvw` in a Claude API response is a Skill's unique identifier. Unlike the Skill's `display_name` label, which is not unique, this string belongs to exactly one Skill. Neither its length nor its format is guaranteed to stay the same over time. It appears in the `id` field of the `BetaSkill` object that comes back from the beta Create Skill endpoint, `POST /v1/skills`.